`GET /v1/organizations/telemetry_destinations/{destination_id}` retrieves one telemetry destination in the Claude API's beta Telemetry Destinations endpoints. A telemetry destination is an OpenTelemetry destination registered for an organization. The call reads three things about it: its configuration, its state, and its most recent delivery results.

```
GET /v1/organizations/telemetry_destinations/{destination_id}
```